# Decision guide: what the rest of the context error tells you

When a request exceeds the model's context window, Claude Code often adds text after `Prompt is too long` or `Context limit reached`. Match that text to an action. Compaction here means summarizing earlier turns to free space.

| Added text | Meaning | Action |
| :- | :- | :- |
| `auto-compact is off · /config to turn it on` | Your user settings have automatic compaction off | Use the **Auto-compact** toggle in `/config` |
| `this conversation's own content is most of it` | Single exchange, dominated by your content | Start with smaller files or less pasted text |
| `the rest is system prompt, tool definitions, and attachment content` | Single exchange, dominated by what travels with it | Reduce attached files or tools, or start with less context |
| `automatic compaction failed`, with a custom `ANTHROPIC_BASE_URL` | Before v2.1.299, the turn ended near an assumed 200K window without sending the request | Set the model's context window, or update to v2.1.299 or later |

**Auto-compact hint.** The toggle writes `autoCompactEnabled` to user settings. The hint, absent before v2.1.235, shows only if a `/config` change would work. It stays hidden when `DISABLE_AUTO_COMPACT`, `DISABLE_COMPACT`, or higher-precedence project or managed settings turned auto-compact off.

**Single exchanges.** These cannot be compacted. The two single-exchange rows apply when the API reports token counts, and both messages state the request size and the limit. Without counts, Claude Code either quotes the provider after `the provider said:` or attributes the size mostly to system prompt, tool definitions, or attachments.

**Unrecognized model ID.** If Claude Code warned about this, the warning can name the window it assumed. Supply the real window whenever the two differ.